`client.beta().messages().toolRunner(...)` returns a `BetaToolRunner`, the beta helper in the Claude API's Java SDK that handles the tool-use request/response cycle. Its argument is built with the beta `MessageCreateParams` from `com.anthropic.models.beta.messages`, with each `BetaRunnableTool` attached through `.addTool(...)`. An enhanced `for` loop over the runner yields Claude's messages as `BetaMessage` objects. This example uses Claude Opus 5.6 and two previously defined tools.

```java
import com.anthropic.models.beta.messages.MessageCreateParams;

BetaToolRunner runner = client.beta()
    .messages()
    .toolRunner(MessageCreateParams.builder()
        .model(Model.CLAUDE_OPUS_5_6)
        .maxTokens(1024)
        .addUserMessage("What's the weather like in Paris? Also, what's 15 + 27?")
        .addTool(getWeather)
        .addTool(calculateSum)
        .build());

for (BetaMessage message : runner) {
    IO.println(message);
}
```